**When `claude_project_id` is filled in**

`claude_project_id` gets a value only in Usage and Cost Analytics API requests that group by it. In any other request it is `null` on every row. SDKs spell the field `claudeProjectId` (Java), `claudeProjectID` (PHP) and `ClaudeProjectID` (C#, Go). The empty value also varies by language: Python gives `None`, Ruby gives `nil`, Java gives `Optional.empty()` and Go gives `""`. Reports by project are a beta feature that uses the header `analytics-usage-cost-2026-08-24`.